**Q: I've seen vendors list one SOC 2 type and leave off the other. Which does Anthropic have for Claude for Work: Type I or Type II?**

Both. SOC 2 Type I and SOC 2 Type II each appear among the compliance credentials that Anthropic maintains for its commercial products. Claude for Work is one of those products, and the Anthropic API is another.

To request copies of the compliance documentation or learn more, go to Anthropic's Trust Portal. The SOC 2 credentials are listed for commercial products specifically. Anthropic addresses consumer plans such as Claude Free, Pro and Max on their own, including when accounts on those plans use Claude Code.